Suppose an organization-owned plugin holds an organization-wide setting plus settings for two groups, and one of the three should go. Each removal request in the Claude Enterprise Plugins API affects exactly one target, named either as `organization` or by the group's `rbac_group_` ID. Group IDs can be looked up with `GET /v1/organizations/rbac_groups`, which needs the `read:rbac_groups` scope. The removal itself needs `write:plugins` on an Enterprise Admin API key and is sent as `DELETE /v1/organizations/plugins/{plugin_id}/installation_settings/{target}`.